**Q: We're adding an Okta custom authorization server with its own rotation schedule next to our managed cloud issuer. Is key rollover for Claude API federation still handled for us?**

Don't assume so for the Okta server. Managed identity providers typically publish new signing keys ahead of first use on their own. An Okta custom authorization server with a configured rotation schedule counts as an issuer that you operate, as do a self-managed Kubernetes cluster and a SPIRE OIDC discovery provider. For such a Workload Identity Federation (WIF) issuer, confirm that the rotation policy publishes new keys before they sign anything. In `discovery` and `explicit_url` modes the lead time is at least 15 minutes, which avoids signature failures of up to 1 minute while Anthropic's key cache refreshes.